The worst case is the right yardstick for one class of latency change on the Claude API. A limit placed above what healthy tasks need is aimed at the tasks that go wrong, so median (p50) and 90th-percentile (p90) times rarely shift when it is added, and those figures say little about whether it works. The class is the stop, a limit that code or the API enforces, such as a task timeout, a cap on calls per task or `max_tokens`.